**Keeping docs current from inside a conversation**

Priya maintains the documentation for a small software team and already does much of her daily work in conversations with Claude. Each time a page needs a correction, she has to leave the conversation and switch to another window. She wonders whether Claude can reach the documentation itself.

The Claude marketplace lists a connector called Mintlify for this purpose. A connector links an outside service to Claude, and this one links Mintlify. Its tagline reads "Search, read, and edit your documentation". According to the listing, the point of connecting Mintlify to Claude is to let users keep their documentation accurate and up to date without leaving their conversations. If Priya's documentation lives in Mintlify, she can open the Mintlify listing in the Claude marketplace and use its "Add to Claude" link.